# Specification: a thread status badge for an operations dashboard

**Scope.** The dashboard shows threads of Claude Managed Agents sessions with async tools (beta, header `managed-agents-2026-04-01`), where the agent starts scripts that make tool calls. A call "waits on you" when it needs an answer from our side, such as a confirmation.

**No new values.** The badge needs no additional statuses, stop reasons or event types, because async tools introduce none. Only the moments of transition differ.

| Badge | Thread state | Tooltip |
| --- | --- | --- |
| Working | `running` | The agent is responding, a script is computing, or the server is running a call. |
| Blocked | idle, `requires_action` | A call waits on us, and nothing can proceed without an answer. |
| Turn ended | idle, `end_turn` | The agent is waiting with no open script and nothing left to read, or we interrupted it. |
| Stopped | idle after a stop | A stop such as the budget occurred. |

**Requirements.**

1. "Working" must not imply that no answer is needed. A thread stays `running` while other work continues, even with a call waiting on us.
2. "Blocked" lists the entries of `stop_reason.event_ids`, labeled as a snapshot of every call waiting at that moment.
3. A change from Blocked to Working must not clear the pending list. The last answer causes that change, but so can an earlier answer, an accepted message, a message from inside the session, or an update that removes a waiting call's tool. The thread can go idle again without any agent response.
4. The session badge shows idle only when none of its threads is `running`.
5. A thread without recent activity isn't flagged as broken. When the organization's sessions reach a rate limit, the server retries the script's call later, and the thread does nothing else until that retry.